**Last month's test conversations are still there**

While tidying up before launch, the developer of a meal-planning app notices that transcripts from weeks of agent experiments still exist. He had assumed that each run vanished once it ended, and he asks whether zero data retention (ZDR) would clear them automatically.

His app is built on Claude Managed Agents (beta, header `managed-agents-2026-04-01`), where this persistence is expected. A session is a stateful resource, and its transcript remains until the developer deletes it. Managed Agents is not eligible for ZDR. There is one exception: self-hosted Managed Agents under Legacy ZDR. An app that runs in `type: cloud` environments, as his does, falls outside that exception. To get rid of the experimental transcripts, he has to delete them himself, and he can make that deletion a routine step after test runs.